**Clues that have to agree across rooms**

An escape-room company uses several agents to design a multi-room game. One drafts the storyline, others design puzzles, and all must respect a shared props inventory. The developer built a small database just to move text between them.

A workflow run in Claude Managed Agents (beta) already offers two channels. The workflow is a program that the session's agent writes to run many agents.

First, each agent returns its result to the program, and the program can pass that result on to another agent. The finished storyline can go to the puzzle designers this way.

Second, a run's agents work with the same files, in the session's sandbox. A props inventory kept there as a file is the same file for the storyline agent and for every puzzle designer.